**A stored fallback credit token that lost characters**

An application might save a refusal's credit token in a database column that is too short and later attach the clipped value to a retry on another model. The Claude API won't accept a token that has been cut off or modified, and it answers with a 400 `invalid_request_error`:

```text
fallback_credit_token: invalid or malformed
```

Sending the original, unmodified token resolves this error. If that value is gone, the retry can go out with no token. Fallback credit is in beta, under the header `fallback-credit-2026-07-01`.